Crew lists at a film-production studio change with every shoot. A developer has the HR system emailing a checklist to an administrator, who then adds and removes people from the studio's Claude Enterprise (claude.ai) organization by hand.

The Admin API can take over those steps. On July 14, 2026, user management entered beta for all Claude Enterprise organizations. For members and invites, it supported:

- listing members and looking one up by email address
- changing a member's role
- removing a member
- sending and withdrawing invites

A sync job can send an invite when a hire is confirmed, withdraw it if the booking is cancelled, and look up a departing editor by email before removing them. Although the feature was in beta, member and invite requests took no beta header. Group and custom-role requests were different: they required `anthropic-beta: ce-user-management-2026-07-13`.